**If we purge a flagged session, do we lose the record of the finding?**

*A teammate wants to clear out old sessions on our self-hosted Claude Managed Agents server. I'm worried that the review of one incident will vanish with them.*

The review survives. Risk detection, the feature in which Claude checks agent sessions for risky behavior, keeps its reviews in your database, and they stay there after you delete the session.

This matters in the other direction as well. If your teammate expects the cleanup to remove everything connected to a session, tell them that deleting the session leaves its risk detection review in place.